Tool use on `bedrock-mantle`, the Messages API endpoint of Claude in Amazon Bedrock, includes five named tools: Text editor, Memory, Computer use, Browser use, and Bash. The server-side tools are excluded, so advisor, web fetch, web search, and code execution cannot be used on this endpoint. Programmatic tool calling, which is grouped under agent infrastructure, is unavailable there as well.